Whoever may inspect a file's metadata on Claude Models on Google Cloud (Anthropic managed) may also download the file, because one IAM permission, `files.get`, spans `GET /v1/files/{file_id}` and its `/content` route. Message batches work the same way: reading `GET /v1/messages/batches/{message_batch_id}` and downloading its `/results` both come under `messageBatches.get`. Keep this in mind when granting `roles/claude.viewer`, which carries these permissions just as the User and Admin roles do.